**We're thinking of making Claude sign-in our only login option. Anyone with a Claude account can approve it, right?**

Not everyone can. Some people are unable to approve any request to sign in with Claude. One example is a person who belongs only to Claude Enterprise organizations, when one of those organizations has verified their email domain. That case is an example rather than a complete list.

`access_denied` on the redirect is the error for a person who declined or who can't approve the request, and the recommended handling is to explain that sign-in didn't complete and offer another way to log in. That requires a second login method, so keep one. Consider too that signing in with Claude is a Beta Service: it is prerelease software and might not be suitable for production use.